**All jobs finished, request still rejected**

Once its last bank export completes, a bookkeeping assistant prunes the tools it considers no longer needed. The next request to the Claude Messages API fails with a 400 containing `must leave the wait tool available after its last message`, though nothing is in progress.

With async tools, the wait tool (named `wait`) has to be available after the last message for as long as `messages` contain a running result or a late result, meaning one that follows an earlier result of the same call. This holds even after every call has ended. Two mid-conversation tool changes can take it away: a `tool_removal` block that withdraws it, or a `tool_addition` block that defines a custom tool named `wait`, which replaces it. The pruning step did the first, so the tool has to be added back with a `tool_addition` block.